**Q: I'm reviewing a PR for the Anthropic SDK for PHP that trusts an API response without checking its shape. I believe I should stay quiet about that. Right?**

Right, in most cases. REVIEW.md in anthropics/anthropic-sdk-php says not to report a missing runtime check of an API response, a missing runtime type check of input the caller's types cover, or missing client-side validation. Don't suggest one as an idiom or for robustness either.

There are two exceptions: a value that decides a security or permission question, and a read into an error body that may not be an object, where that read would otherwise throw. The fields read still pass through as-is.

Also leave out what an application can do to its own process, credentials or telemetry.